# Worked example: giving every user a ready-made project in Claude Desktop on 3P

An administrator wants each user of Claude Desktop on 3P to start with a project for writing release notes. The managed-configuration key for this is `managedProjects` ("Managed projects"), an array of objects supported since version 20.10192.0. The values, written as JSON, also enable project coordination:

```json
{
  "projectsEnabled": true,
  "projectCoordinatorEnabled": true,
  "managedProjects": [
    {
      "id": "release-notes",
      "name": "Release notes",
      "description": "Draft notes for each release.",
      "instructions": "Group changes by feature and keep entries short."
    }
  ]
}
```

Two of the four string attributes are required. `id` is an identifier that the administrator chooses, unique in the list and made of lowercase letters, digits and hyphens; a new ID makes a new project. `name` is the text in the user's list of projects. The optional `description` is a short text that users see with the project, and the optional `instructions` are given to Claude in each task in it.

Every user receives a separate copy and may change, archive, or delete it. If the administrator later edits `instructions`, the edit reaches only copies that users haven't changed. Removing the entry leaves users with their copy.

`projectCoordinatorEnabled` (boolean, since 18.57950.1) lets Claude coordinate the organization's projects across threads, files, and repositories. It needs `projectsEnabled` on, which is why both appear above. With `autoModeEnabled`, project chats and their threads normally run in Auto mode unless a user picks another mode.

One project has a particular behavior. In **Ask your org**, Claude answers questions about the organization from the connectors that the user has on, as it does in the claude.ai project of the same name.